At a local history museum, an archivist has received a batch of PDFs from a donor. Some are scanned letters, others are filled-in forms, and he wants to find out what is in the files and get their content out.

For examining and extracting, the Avanquest PDF API Extension lists four tools: `pdf_analyze_tag`, `pdf_insight`, `pdf_document_extract` and `pdf_ocr`. OCR stands for optical character recognition, the reading of text from an image of a page, so `pdf_ocr` is the name to look at for the scanned letters. The extension itself is an MCP server that lets Claude Desktop use PDF tools through the Avanquest PDF API, and its Claude marketplace listing describes its features as including advanced analysis of tags, forms, signatures and attachments.